`resolution` records how a spend limit increase request was resolved, and it is `null` while the request is pending. After a call to the Claude API's beta Approve Spend Limit Increase Request endpoint, it reads:

```json
"resolution": {
  "type": "decision"
}
```

The `decision` variant covers any resolution other than automatic approval: an approve or deny call to the API, an admin's action in claude.ai, or an action by Anthropic.